Three states are possible for a Connector Request, which is how the Claude platform tracks members' requests for a directory connector within an organization. Code that reads a request's status through the beta Connector Requests API has to handle these strings:

```
"approved"
"denied"
"pending"
```

The type that enumerates them is named `BetaConnectorRequestStatus`.